**I write Agent Skills as if onboarding a brand-new intern. Right approach?** *Every term defined, every step motivated. Better safe than sorry, I thought.*

Start from the opposite default. When authoring a Skill, assume Claude is already very smart, and add only the context that Claude doesn't already have. A definition of what a PDF is, for example, repeats information Claude already has while using space in the context window it shares with the conversation.

Put each piece of information in your `SKILL.md` through three challenges:

- "Does Claude really need this explanation?"
- "Can I assume Claude has this information?"
- "Does this paragraph justify its token cost?"

Material that survives the questions is context Claude lacks, and it stays. The rest can be removed.